**How the constraint moved: AI-nization at Rakuten**

Rakuten calls its remaking around AI "AI-nization," a company-wide effort to infuse AI into everything it does for customers, business partners, and employees. Anthropic's July 2026 article on Rakuten and Claude Fable 5 describes how the limiting factor in that effort moved from one place to another as agents spread.

Deployment itself was quick. Within a week of the arrival of Claude Managed Agents, four functions at Rakuten (product, sales, marketing, and finance) had agents, connected to the company's own task system as well as Slack and Microsoft Teams.

The first shift concerned who could build. For Yusuke Kaji, General Manager of AI for Business, and his team, the limit on building agents had been who could write code; it became who understands the business problem. Kaji observed that "The modern corporation is designed to minimize the cost of communication," and he argued that agents like Claude Code can also minimize the cost of new innovation, such as a quick move from idea to production. A capable person given agents that hold context and taste could, in his words, "scale their potential 100 times more."

A further constraint surfaced once agents ran around the clock in every function. Rakuten's agents closed issues roughly 10x faster across every domain, yet the organization kept taking on more tasks. Human judgment became the scarce input, because adding agents does not add judgment. The faster the agents ran, the more progress depended on a person closing the loop.